**Q: Claude sometimes pastes a live key into a shell command. Can Claude Code strip it out before the command runs?**

Yes. A hook is deterministic code that Claude Code runs at a fixed point in its loop, and a PreToolUse hook fires before a tool call. Register one on the Bash tool and point it at a script such as `.claude/hooks/redact-secrets.sh`. The script needs `jq`, and you make it executable with `chmod +x`:

```bash
#!/bin/bash
jq 'if (.tool_input.command // "" | test("sk_live_\\w+")) then {
  hookSpecificOutput: {
    hookEventName: "PreToolUse",
    permissionDecision: "ask",
    permissionDecisionReason: "Replaced a live key with a placeholder",
    updatedInput: (.tool_input | .command |= gsub("sk_live_\\w+"; "REDACTED"))
  }
} else empty end'
```

Any text matching `sk_live_\w+` becomes `REDACTED`. Because the decision is `ask`, you see the rewritten command and approve it before it executes.